**How Claude Code suggests a model after refusing a switch**

A rejected model string in Claude Code is followed by a pointer to the nearest alias or model ID. The display name `Sonnet 5`, sent by an app, is echoed as `Sonnet5` and answered with `Did you mean 'claude-sonnet-5'?` Some strings resemble nothing closely enough, and then the text is `Run /model to see available models.`, except in sessions started by the Desktop app, where it is `Switch to a different model.` All three wordings are the trailing hint of the "is not a recognized model id" error.